So that a proxy's per-user limits hold, the gateway in Claude Code 2.1.267 stopped failing over to the next upstream on certain 429 responses. A developer whose email was forwarded now receives the 429 unchanged. Before this release the request moved on to another upstream. The behavior applies to gateway upstreams that use `forward_user_identity`.